Finding out whether a shell profile is printing text ahead of a Claude Code hook's JSON takes three steps, and the transcript won't help when the hook exited 0. First, start Claude Code with `claude --debug`. Second, do whatever triggers the hook, meaning the user-defined command that runs at that lifecycle event. Third, open the debug log and look for the message `Hook output does not start with {`.